An agent harness may have both a user comment and its own reminder to deliver after a tool round. With Claude Haiku 5.5 or Claude Sonnet 5.5, keep the two out of the same block. Since each is appended and earlier history stays untouched, the check that protects replayed thinking is indifferent to either placement. The comment becomes a `text` block after the last `tool_result`, and the reminder follows that `user` message as a separate mid-conversation system message.